**Halfway through a Claude Managed Agents session I need to add system-level instructions. Can I, and do they last only one turn?**

You can, with the `system.message` event, provided the model supports it. In Claude Managed Agents (beta), this event appends privileged system-level context to the conversation. The effect isn't limited to a single turn: the context applies to the turn that it accompanies and to every turn after that.

Support depends on the model, and only some accept the event. If the primary model is unsupported, the API rejects it with `model_does_not_support_mid_conversation_system`. Seeing that code means the primary model can't take `system.message`, so confirm model support before building a feature on it.